**Q: On one project a smarter Claude tier finished tasks with far fewer tokens. Can I plug that ratio into the cost model for a different project?**

Carry over the direction and leave the number behind. Smarter tiers do spend fewer tokens per task, but how many fewer depends on the workload regime and on the particular pair of models being compared. The economies measured so far are also single-draw readings.

In a Claude model × effort cost search, this evidence matters at the cost-plausibility screen, which decides whether a tier stays in the grid: evidence suggesting that a tier closes its price gap in your workload's regime is a reason to keep it. The actual size of any saving has to be measured on the new project's own eval.